**`session.status_idle` doesn't always end the turn**

`session.status_idle` ends a read loop on a self-hosted Claude Managed Agents server unless its `stop_reason.type` is `requires_action`, which marks a pause for a tool call. The first example in the hosted Session event stream guide closes the stream at any pause. Start from a loop that checks the stop reason instead, as in this Python SDK excerpt, where `stream` comes from `client.beta.sessions.events.stream(session_id)`:

```python
for event in stream:
    match event.type:
        case "session.status_idle":
            if event.stop_reason.type != "requires_action":
                break
        case "session.status_terminated":
            break
```